**I see `decision` on some of our spend limit increase requests in the Claude API. I've been reading that as "somebody called the approve or deny endpoint." Is that all it means?**

It covers more than that. In the Claude API's beta Spend Limit Increase Requests resource, `decision` is the resolution for everything except automatic approval. It includes an approve or deny call to the API, an admin's action in claude.ai, and an action by Anthropic. The other value, `auto_approval`, appears when the request was approved automatically under the organization's auto-approval setting. So a request marked `decision` may never have passed through your API calls at all; for example, an admin could have acted on it in claude.ai.